An insurance-software developer wants Claude to work through a multi-screen claims form, but his script makes one API call, performs one click, and exits. The computer use tool needs an agent loop: Claude requests actions, the application runs them and returns results, and the cycle repeats. A simplified version with the Anthropic Python SDK:

```python
client = anthropic.Anthropic()
TOOLS = [{"type": "computer_toolset_20260801"}]

def sampling_loop(model, messages, max_iterations=10):
    for _ in range(max_iterations):
        response = client.messages.create(
            model=model,
            max_tokens=4096,
            messages=messages,
            tools=TOOLS,
        )
        messages.append({"role": "assistant", "content": response.content})

        tool_results = process_tool_calls(response)
        if not tool_results:
            return messages

        messages.append({"role": "user", "content": tool_results})

    return messages
```

Each response joins the history as an assistant message. `process_tool_calls` is an application-side helper that runs the requested actions in order and collects their `tool_result` blocks. An empty list means the task is complete; otherwise all results go back in a single user message. `model` must support the toolset, as `claude-opus-5-6` does.